Customer-owned storage, one of the two parts of Anthropic's beta Enterprise Frontier Safeguards (EFS), is a bucket in your cloud account that receives Sealed Safety Data. Three kinds of content make up that data: prompts, responses, and model reasoning. All of it is encrypted in Anthropic's format. Owning the bucket does not give your team the ability to read what EFS writes there.